**How to start learning Claude on Google Cloud**

Two training resources are offered for Claude on Google Cloud, the offering that runs Anthropic's Claude models on Google Cloud: a certification course and a hands-on tutorial. One workable order for using them follows.

1. **Know what the agents are built from.** Anthropic says production agents on Claude on Google Cloud rest on Claude's frontier performance, support for MCP (Model Context Protocol), and Google Cloud's platform.

2. **Take the certification course.** It is complimentary and teaches deployment of Claude on Google Cloud from setup to production. The topics are building agents, implementing tool use, and setting up RAG (retrieval-augmented generation). Learners who complete it earn a certificate.

3. **Work through the BigQuery tutorial.** This hands-on tutorial shows how to connect Claude to BigQuery through Cloud API Registry. The project is an agent that does three things using natural language: it discovers datasets, reads schemas, and runs SQL queries.

4. **Begin your own project.** Claude on Google Cloud runs on serverless infrastructure, which scales with the workload. Anthropic says a team can get started on it immediately.

Alongside these, a webinar library holds on-demand sessions and upcoming events from Anthropic and Google Cloud experts.